# Worked example: one turn through the road trip planner

Follow a single request through Anthropic's road trip planner quickstart, a Next.js chat built on a Claude Managed Agents session. The user types: "Plan a 5 day road trip split between Zion and Bryce Canyon for the first week of October."

1. **The message goes out.** The browser posts to `/api/chat`, and the server calls `sessions.events.send(user.message)`.

2. **The stream carries the turn back.** One EventSource connects to `GET /api/stream`, a thin SSE proxy in `src/app/api/stream/route.ts`. It forwards `GET /v1/sessions/{id}/events/stream` with `event_deltas[]=agent.message` and `event_deltas[]=agent.thinking`, which mix previews into the buffered event log. An `agent.thinking` preview arrives the moment extended thinking starts.

3. **The agent calls a vendor API.** In the sandbox, `$NATIONAL_PARK_SERVICE_API_KEY` is only an opaque placeholder. At egress the real key replaces it, provided the host is allowed and the position matches the credential's `injection_location`. Tool calls and their results, along with retries and usage, appear on the same stream.

4. **A second agent reviews the draft.** The planner, a `multiagent` coordinator, spawns its one roster entry, a reviewer running Opus, as a session thread, messages it the itinerary and waits. The stream shows `session.thread_created`, `agent.thread_message_sent` for the draft and `agent.thread_message_received` for the critique, all as ordinary session events.

5. **The browser renders everything.** `agent.message` previews bring the reply token by token. In `src/lib/use-managed-agent-session.ts`, the SDK helper `accumulateManagedAgentsEvent` folds those previews together. `src/lib/transcript.ts` turns the event log into renderable turns and folds the thread events into the rail and the chat.

Without previews, according to the README, the user would see several blank seconds and then a paragraph.